"Building a session browser" is a March 2026 recipe in the Claude Cookbook (platform.claude.com/cookbook), written by Qing Wang and tagged Claude Agent SDK and Agent Patterns. It covers five operations on Claude Agent SDK sessions that are stored on disk: listing, reading, renaming, tagging, and forking them. The recipe uses these operations to build a conversation history sidebar, and it does so without requiring the developer to write a transcript parser.